**`output_config.format` as the replacement for the beta field**

`output_config.format` is where a Claude API request places its schema for JSON outputs, and it needs no beta header. It replaces `output_format`, the deprecated field from the structured outputs beta. The old field is still accepted with the `structured-outputs-2025-11-13` beta header, and without the header the API answers with a 400 error. In the Ruby SDK, the current form looks like this, with `ContactInfo` as a class extending `Anthropic::BaseModel`:

```ruby
message = client.messages.create(
  model: Anthropic::Model::CLAUDE_OPUS_5_6,
  max_tokens: 1024,
  messages: [{ role: "user", content: "Extract the contact: John Smith (john@example.com)" }],
  output_config: { format: ContactInfo }
)
```